The `modelPricing` setting, which makes Claude Code report costs at an organization's contracted rates, is delivered as managed settings. Four delivery routes are available: server-managed settings, an MDM policy, a `managed-settings.json` file, or a policy helper. The setting requires Claude Code v2.1.242 or later. Because it holds terms entered from the contract, an administrator should update it whenever that contract changes.